**Forwarded messages at a tabletop game campaign writer**

"Is this message real?" A game master forwards an email to the maker of a campaign-writing app and adds that she also saw a limit on spending. The maker searches his own mail templates and settings screens and finds no match for either.

The explanation is Linked billing, the Claude Platform OAuth feature that his app uses. Emails and spend caps are both part of what customers see when an app uses Linked billing, alongside an approval page. His help center should therefore tell game masters to expect all three, and he should learn what the caps and emails look like before answering more questions.

Any help article deserves a periodic check, because Claude Platform OAuth is a Beta Service. This prerelease software can change its endpoints, parameters, and behavior during the beta, and it might not be suitable for production use.